**Package-level permission rules vanish in an isolated session**

Yuki launches Claude Code from `packages/api/` with `--worktree`. The checkout is as small as her package's settings ask, but the permission rules and hooks in `packages/api/.claude/settings.json` don't apply.

Timing explains it. Claude Code reads `sparsePaths` (which directories to check out) and `symlinkDirectories` (which to link instead of copy) from the starting directory before it creates the git worktree. Once the worktree exists, the session's working directory is the worktree root, not the subdirectory she launched from. Project settings then load from the worktree root's `.claude/settings.json`, the checked-out copy of the repository root's file.

Yuki puts the permission rules, hooks, and anything else she needs inside worktrees into the repository root's `.claude/settings.json`. She also keeps `.claude` in `sparsePaths`, since root-level directories are checked out only when listed.